To see which portfolio companies are off plan, a general partner team needs operating actuals set beside budget or plan, the variances worked out and the results rolled up to fund level. The Chronograph GP plugin for Claude covers those steps using Chronograph company metrics, and the component responsible for them is named `chronograph-budget-vs-actuals-variance`.